# How to write REVIEW.md for Claude's pull request reviews

`REVIEW.md` is the policy that tells Claude how to review pull requests. The tech lead writes it and places it at the repo root.

1. **Name the passes.** Split the review by concern: bugs and logical errors, security and vulnerabilities, and compliance. Compliance is checked against `spec.md` (the spec), `plan.md` (the implementation plan) and your design principles.
2. **Define severity.** State what earns the label Important and what is only a Nit.
3. **List what to skip.**

This four-section file does all three and also limits nit volume:

```markdown
# Review instructions
## Passes
Run three passes and tag each finding with its pass:
- Bugs: logic errors, broken edge cases, subtle regressions
- Security: injection risks, authentication gaps, PII in logs
- Compliance: the change matches spec.md, plan.md and our design principles
## What Important means here
Reserve Important for findings that would break behavior, leak data
or breach a policy. Style and naming are nits.
## Cap the nits
Report at most five nits per review; summarize the rest as a count.
## Do not report
Generated files under src/gen/ and anything CI already enforces.
```

The results appear in the PR's check run, where each finding has a severity (Important or Nit), a file and line, and a description of the issue. A typical row reads: Important, `portal/src/claims/StatusPanel.tsx:22`, Compliance: the panel fetches on every render although `plan.md` says it must cache.

That row shows why the compliance pass is worth including. It reads the committed `plan.md`, which a reviewer studying only the diff would not have open, so it finds departures from the plan that the changed lines alone do not reveal.